# Worked example: three responses to one S3 attach request

A developer uses the Admin API to attach an activated Amazon S3 bucket to a workspace under Enterprise Frontier Safeguards (beta). The bucket is registered as External Storage, and the request names it in both `safeguards_storage` and `transcripts_storage`.

**First response: 503, `authorization_check_unavailable`, with `Retry-After`.** Anthropic couldn't check its approval just then. Nothing changed, so the developer waits the stated number of seconds and sends the identical request. A 503 without any `error.details.error_code` would have meant something else: Anthropic couldn't run its bucket check. That calls for another try in a few minutes, and a word to the account team if it continues.

**Second response: `approval_required`.** The developer nearly files this as a storage approval problem, but that would be `grant_required`. This code concerns Anthropic's approval to turn off Anthropic Human Review. The developer gets that approval and resends.

**Third response: 400, `storage_verification_failed`.** `error.details.failed_checks` holds one object whose `check` is `transcripts_support`. A failed check changes nothing, so `safeguards_storage` isn't attached either. On S3, resending doesn't help, and the object's `message` explains why. On Google Cloud Storage, the developer would instead follow the `message` and resend.

Other values of `check` for `transcripts_storage` lead elsewhere. `already_registered`, or an error saying that storage can't be attached for transcripts yet, means contacting the Anthropic account team. (`already_registered` for `safeguards_storage` on S3 uses the same fix as at activation.) Any other check is fixed as its `message` says before resending.

The developer then sends the request without `transcripts_storage`. If Anthropic accepts it, only `safeguards_storage` is attached. If it returns `transcripts_storage_required`, the options are a bucket that can receive Transcripts and Safety Cases, or the account team.